Three details describe a repository that a Claude Managed Agents session should clone in this Python SDK example: its address, a token with access to it, and the branch to check out. The token is read from an environment variable, which requires `import os`, and the branch is `main`. Together they form a resource of type `github_repository`, passed to `client.beta.sessions.create`. The token is never echoed in API responses.

```python
resources=[{
    "type": "github_repository",
    "url": "https://github.com/owner/repo",
    "authorization_token": os.environ["GITHUB_TOKEN"],
    "checkout": {"type": "branch", "name": "main"},
}],
```